Inference hooks, Anthropic's inline data loss prevention (DLP) feature for Claude Enterprise, divides the work between two parties. The organization's own DLP server makes the decision to block or allow a piece of content. Claude then enforces that decision in real time, so unapproved content is blocked before it reaches Claude. Anthropic released the feature in beta on August 5, 2026.